# Test plan: confirming that a Claude beta reached the platform

A harness that replays Claude's `thinking` blocks learns about dropped blocks from the `input_transformations` field of the response. That field depends on the `thinking-binding-controls-2026-08-01` beta. If the name never arrives, the response omits the field and blocks are dropped without notice. A test suite therefore has to establish delivery before it interprets a count of zero drops.

**Case 1: header platforms.** For the Claude API, Claude Platform on AWS, Microsoft Foundry, Google Cloud and Claude in Amazon Bedrock (`bedrock-mantle` endpoints), capture the outgoing HTTP request and assert that it contains:

```
anthropic-beta: thinking-binding-controls-2026-08-01
```

**Case 2: several betas.** Assert that exactly one `anthropic-beta` header is sent, with the names separated by commas. Google Cloud reads a single header of that name and disregards any others, so a client that emits one header per beta loses some of them there.

**Case 3: Amazon Bedrock InvokeModel.** This API does not look for betas in a header. Assert on the request body instead:

```json
"anthropic_beta": ["thinking-binding-controls-2026-08-01"]
```

Each beta is its own array element. The comma-joined form belongs to the header.

**Case 4: availability.** A beta's name is spelled identically wherever it is accepted, so one constant serves every target. Acceptance is a separate matter, because some platforms do not take some betas. Record support per platform and do not infer it from the Claude API.

**Reading the results.** A run in which the beta was missing is inconclusive. Silence in that run says nothing about whether the conversation history is free of edits, and it should not be reported as a pass.